**Making the poller stop when the queue is empty**

*After a webhook wakes my self-hosted Claude Managed Agents worker, I want it to clear whatever is queued and then quit instead of waiting for more. Which poller settings?*

Two settings on the Python SDK's work poller, which claims items from your environment's queue, cover this. `drain=True` ends the iteration as soon as the queue is empty. `block_ms=None` makes polling non-blocking; the alternative is a value from 1 to 999.

```python
client.beta.environments.work.poller(
    environment_id=environment_id,
    environment_key=environment_key,
    block_ms=None,
    reclaim_older_than_ms=2000,
    drain=True,
    auto_stop=False,
)
```

Iterate over that with `async for` on an `anthropic.AsyncAnthropic` client and pass each item to `handle_item()`. In TypeScript the same two options are written `drain: true` and `blockMs: null`.